**Moving human review up to intent and risk**

Engineers can spend review time on whether a change does what the plan intended and whether its risk is acceptable once every pull request receives the same review passes and findings arrive ranked by severity. Claude works on both sides: it checks incoming pull requests against organizational policy and responds to comments left on its own. The agent's work stops at the production gate, and governance applies while it acts. Anthropic's AI-native SDLC playbook (August 21, 2026) places this review play in Stage 5, Deploy.